**Q: I put logging in `canUseTool` so I'd record every tool call, but file edits never show up. I'm running in `acceptEdits` mode with the TypeScript Agent SDK. Is this a bug?**

That's expected behavior. `canUseTool` stands in for the permission prompt, so the Claude Agent SDK for TypeScript calls it only when a call would prompt. Two kinds of calls run without reaching it:

- Calls approved by an `allowedTools` entry or by an allow rule in settings
- Calls approved by the permission mode, such as a file edit in `acceptEdits` mode

Your edits fall into the second group. To check these calls, use a `PreToolUse` hook, which runs for them too.